**Decision Guide: Which Ready-Made Claude Offering Fits the Team?**

Anthropic and its partner Intuit offer plugins, workflows and artifacts aimed at particular kinds of organizations. The questions below match a team to a starting point.

**Does the team keep the books, for its own business or as an accountant?** Intuit's QuickBooks and Accountant Suite plugins are the match. They let businesses and accountants manage their books in Claude, and they let the user review changes before those changes are saved.

**Is the user an owner who wants broader help with a small business?** Anthropic announced new Claude for Small Business workflows and integrations meant to help owners run and grow their business. An owner who also wants training can look to the Claude SMB tour, Anthropic's tour for small businesses. Its next leg was announced at the same time and includes free partner webinars and community-run workshops.

**Is the organization a verified nonprofit?** The Claude for Nonprofits plugin brings new skills to every verified nonprofit organization. It takes on the operational work that stretches small teams across three areas: fundraising, marketing, and hiring. Anthropic states the offer for nonprofits that are verified.

**Is the work legal work?** Claude for Legal includes ready-to-use artifacts for it. A team can adapt these with its own data and connectors and then share them across the business. Connectors link Claude to tools that a team already uses, such as email, calendar, files and chat.

A bookkeeper at a shop would therefore begin with the QuickBooks plugin, while the shop's owner would begin with the Claude for Small Business workflows.